**The `search-worker` agent in Claude Managed Agents (beta)**

`search-worker` is the cheap reading agent in the Claude Cookbook orchestrator-pattern notebook, published July 2, 2026. It is an ordinary Managed Agents definition, created with the Anthropic Python SDK, that runs on the notebook's default worker model, `claude-sonnet-5-5`. Its `tools` entry disables the whole `agent_toolset_20260401` toolset by default and then enables only `web_search` and `web_fetch`.

```python
import anthropic

client = anthropic.Anthropic()
BETAS = ["managed-agents-2026-04-01"]
WORKER_MODEL = "claude-sonnet-5-5"

worker = client.beta.agents.create(
    name="search-worker",
    model=WORKER_MODEL,
    tools=[
        {
            "type": "agent_toolset_20260401",
            "default_config": {"enabled": False},
            "configs": [
                {"name": "web_search", "enabled": True},
                {"name": "web_fetch", "enabled": True},
            ],
        }
    ],
    system="Research one focused sub-question. Finish by calling send_to_parent with your report.",
    betas=BETAS,
)
```